`ANTHROPIC_ENVIRONMENT_KEY`, the credential that gives a worker access to one environment's work queue in Claude Managed Agents self-hosted sandboxes, is the operator's to safeguard. Custody and rotation both fall to you, the party running the sandbox infrastructure. Store the key in a secrets manager, and rotate it whenever it has been exposed. Anthropic cannot fast-revoke an environment key that has leaked.